`mcp-proxy` is the image that carries the `setup` binary, the setup component for MCP tunnels on Claude Platform (research preview). In a Docker Compose deployment, the invocation pattern is `docker compose run --rm setup <subcommand>`, where the subcommand is `init` or `renew-cert`. Reissuing the server certificate, for instance, starts like this:

```bash
docker compose run --rm setup renew-cert
```

Since Compose runs outside a Kubernetes pod, the command also needs an `--output` destination such as `dir:/path`.